An innovation lead keeps losing her senior leaders' attention during slide presentations about AI. They nod politely and change nothing. She needs a format that makes them see what the tool can do.

IG Group solved this with a hands-on exercise during its adoption of Claude for Work. Its team built a structured activity that walked executives through a complete business analysis workflow, showing how Claude could assist with every step of a strategic project, from brainstorming to presentation. Olga Pirog of IG Group says in Anthropic's case study that executives watched Claude turn a days-long process into one of under two hours and "were completely blown away." She adds that the hands-on experience immediately expanded their view of AI's potential across the business.